**Q: We run Claude Code on Amazon Bedrock with the model given as an ARN. Subagents with `model: opus` just use the same model as the main session. What's going on?**

Claude Code probably can't determine which family your parent model belongs to, as happens with a Bedrock ARN it can't look up. With the family unknown, a subagent using the `opus` alias runs on its parent conversation's model.

The case is narrow: it covers only the `opus` alias, and only on providers other than the Anthropic API. To select the Opus version those subagents use, set `ANTHROPIC_DEFAULT_OPUS_MODEL`. Separately, a parent that Claude Code recognizes as an Opus model also passes its model to `opus` subagents, because the families match.